The list rules in the sample `<avoid_excessive_markdown_and_bullet_points>` prompt, a prompt for reducing Markdown in the output of current Claude models, forbid ordered and unordered lists with two exceptions:

```text
DO NOT use ordered lists (1. ...) or unordered lists (*) unless: a) you're presenting
truly discrete items where a list format is the best option, or b) the user explicitly
requests a list or ranking
```

Outside those cases, the prompt has Claude fold items naturally into sentences and never output a series of overly short bullet points. How well this strictness fits depends on the model, since it can suppress structure that the content needs.